The coordinator of a community sports league needs a registration site before sign-ups open on Friday. The freelancer he usually hires is quoting two weeks, and he asks how much faster an AI builder is said to be.

Anthropic's case study on Emergent gives a direct comparison. It says that projects that would traditionally take a freelancer two weeks get built in two hours on Emergent's Claude-powered platform. Emergent is an AI platform whose autonomous coding agents work in cloud-based development environments, where they write code, manage databases, handle deployment and debug issues without human intervention. Its web platform was packaged so that anyone could start building immediately. The two-weeks-to-two-hours comparison is the case study's claim about projects of that size.